Lucia works in QA at a retailer where nobody hands out keys for AI tools; staff use their company accounts. She has a Claude Code session open and can't tell whether she ever completed the login.

Her employer operates an LLM gateway, a proxy between Claude Code and the model provider, and has developers sign in with their company account. In that arrangement, Claude Code's `/status` menu includes a `Gateway sign-in` line on the **Status** tab. The line appears when the organization uses this company-account sign-in.

Lucia runs `/status` and sees that `Gateway sign-in` reads `not signed in`. The remedy is one command in Claude Code:

```
/login
```

To confirm the gateway connection afterwards, she sends a prompt and checks that Claude responds normally, without an error.